On Monday, a support technician named Dele starts getting reports that the newest build of his company's Windows video-consultation app fails with the number 105035. The one recent change is a new step that stamps the company's signature on everything it ships.

That step is the thing to examine. According to the Windows Meeting SDK deployment guide in the Zoom plugin (partner-built, in Anthropic's knowledge-work-plugins repository), Error 105035 and fatal errors come from re-signing protected Zoom Meeting SDK files or adding a new digital signature to them. The protected files are `CptControl.exe`, `CptHost.exe`, `CptInstall.exe`, `CptService.exe`, `CptShare.dll`, `zzhost.dll`, `zzplugin.dll` and `aomhost64.exe`.

The solution is to skip these files in the code signing process during build and deployment. Dele asks the build team to exclude all eight from the signing step and produce the package again.